When a deployment accepts 1M-token context for a model, and only then, Claude Desktop on 3P can be told to add a 1M variant of it to the model picker. An administrator can go further and reduce that model to a single picker option that requests 1M from the provider, which has no effect on an entry that does not offer 1M. In the model's `inferenceModels` entry, the first behavior is `supports1m` and the second is `prefer1m`.

```json
{"name": "claude-sonnet-5", "supports1m": true, "prefer1m": true}
```